**Sorting out the vocabulary**

A high school librarian keeps running into three unfamiliar words when reading about Claude, and he cannot tell them apart. He also has a more basic doubt: for a given job, which of two ways of working with Claude should he open?

Both questions belong to the Cowork basics part of Anthropic's webinar "Building your first workflow with Cowork." That part explains connectors, skills and plugins in simple terms, and it addresses when to use Cowork versus Chat. The webinar is meant for brand new users, so it includes an overview of what Cowork is and how to get started. It is a 45-minute session from Anthropic's Customer Success Team, offered on multiple dates. A Q&A follows the live build-along, which gives the librarian a place to raise whatever remains unclear about the three terms or the choice between Cowork and Chat.